Certain team norms help multiplayer agents, the AI agents in a team of humans and agents, give effective support to the people they work with. Team leads and innovators who want to pinpoint which norms do this can learn it on Claude Academy. Identifying those specific norms is listed among the outcomes of the course named "Building Effective Human Agent Teams (Beta)".